Linked billing is an Anthropic feature, currently in beta, that lets a customer pay for Claude usage in a partner's product from the customer's own Claude Platform organization. No API key has to be shared with the partner for this to work. The feature is separate from Claude Marketplace purchases, and it is available only when the partner's product supports it.